**Q: How long should my note about AI use be? Is one version enough for every reader?**

The length depends on the audience, because different readers need different levels of detail. An AI diligence statement (your acknowledgment of AI's role in the work, plus your responsibility for it) might be brief in an internal strategy document, while one that accompanies a regulatory submission should be thorough. Adapting it is the third step when you draft the statement with Claude or any other AI tool, and you can ask the tool to make the adjustment:

```
Can you create two versions of this AI diligence statement? One for the full internal report (2-3 paragraphs) and a shorter one for the executive summary slide deck (2-3 sentences).
```